**How citations change the Claude API response**

Citations, once enabled on a document in the Claude API, make Claude's response more complex. You no longer receive simple text. The response is structured data that includes citation information for each claim, meaning details about where in the supplied document the supporting material is found. For a PDF, those details cover the quoted passage, the document's index and title, and the pages where the passage begins and ends.